When every citation in a deliverable carries a `[verify]` tag and the reviewer note at the top says sources weren't verified, that is how Anthropic's claude-for-legal IP Counsel Plugin (`ip-legal`) behaves with no research tool connected. It continues to function in that state. Because its citation guardrails rely on a research tool, however, the plugin's README recommends making that connection the first step.